**I own our lab's Claude Team organization and want to add the scvi-tools skill. Is there anything I need to switch on before I upload the file?**

Two switches need to be on. As an Organization Owner on a Team or Enterprise plan in Claude.ai, open Organization settings, search for "Skills" and click the first result. There, make sure that the switch for skills and the switch for code execution are both turned on; having only one of them enabled does not complete this step. Once both are on, you can move to uploading the ZIP file of the scvi-tools skill, the scVI-Tools skill bundle for single-cell analysis, in your organization's skills and plugins.